The "remove project" button in a comic-scripting app deletes a row from the app's own database and does nothing else. Its developer assumed the agent's record of each brainstorming run would expire by itself after a while.

With Claude Managed Agents, the beta harness that runs the app's agent, it does not. Each run is a session, a running agent instance working on a task, and sessions are stateful resources. A session's transcript persists until you delete it.

Control stays with the developer: sessions can be deleted through the API at any time. The fix is to store the session behind each project and have the button's handler delete that session through the API as well. If the app uploaded reference files for the project, those are deleted separately.